Laying out a small project for an agent, with code in a subfolder and a config file beside it, fits easily within the ceiling of 500 files that each Claude Managed Agents (beta) session supports. Every uploaded file gets a separate entry naming its ID and destination, as in this Python list:

```python
resources = [
    {"type": "file", "file_id": "file_ghi789", "mount_path": "/src/main.py"},
    {"type": "file", "file_id": "file_def456", "mount_path": "/config.json"},
]
```

Supply the list at session creation as the `resources` array (`Resources` in C# and Go).